Details of the operating system and host, namely `os.type`, `os.version` and `host.arch`, entered Claude Code's OpenTelemetry (OTEL) resource in version 1.0.51, together with `wsl.version` for cases where Claude Code runs on Windows Subsystem for Linux. Earlier telemetry additions were the Active Time metric, from 1.0.39, and the `terminal.type` and `language` logging attributes, from Claude Code 1.0.28.